**I need structured output and streaming in a threaded Claude conversation, and we haven't settled on a language. Would picking Java or PHP over Python cost us anything in the thread helper?**

The SDK helper for message threads (beta, Messages API) has the same behavior in Python, TypeScript, C#, Go, Java, PHP and Ruby. Names and call shapes vary: Ruby sends a turn with `send_message`, while Go creates the helper with `NewThread`.

Both of your needs are among the helper's capabilities. Beyond plain sends, it offers streaming a turn, structured output, a tool runner on the thread, and `append`, `update`, `fork` and `params`. Each language has a minimum release, such as Java 3.2.0, PHP 1.2.0 and Python `anthropic` 2.2.0. Rust is the exception: its SDK has the `thread` parameter but no helper.